Halfway through a setup script, a contractor's connection stalls while he is adding a rule that lets Claude Tag sessions reach a supplier's host. The call timed out, and he cannot tell whether the rule was saved. He hesitates to run the step again. The request in question is Create Bundle Domain, a beta endpoint of the Claude API that adds a Bundle Domain, a rule allowing or blocking requests in the sessions that can use a Bundle:

```
POST /v1/organizations/claude_tag/bundles/{bundle_id}/domains
```

This request can be sent again after a timeout or a 5xx error. If the Bundle Domain was stored, the repeated request returns 409. His script can therefore resend the same request after either kind of failure and treat a 409 on the retry as a sign that the rule is already in place.